The `post-session` hook of a Claude Code self-hosted runner (v2.1.236 or later) runs before release when the session is idle after a turn or timed out at startup. The runner stops the Claude Code child, lets the hook finish, and only afterward releases the session. A session whose turn has ended and that holds only background tasks counts as idle. Although a released session can resume on another runner, a user message that arrives while the hook is running can't trigger that before the hook completes. Self-hosted environments are in public beta on Team and Enterprise plans.